**The sandbox on machines connected with Add compute**

On a machine connected with the Claude Science **Add compute** command, code runs inside a sandbox that limits the files and sites it can reach, which helps keep the machine and its data safe. You can turn the sandbox off when code needs more, though an Owner on a Team or Enterprise plan can block that. Unsandboxed code can do anything you can on the machine, including deleting files and sending your passwords and data to anyone. In **Auto** mode, Claude can also run code without asking you first.